The GNU General Public License (GPL) version 3, in its preamble, places responsibilities on anyone who distributes copies of a program covered by it, whether gratis or for a fee. The distributor must pass on to recipients the same freedoms the distributor received. The distributor must also make sure recipients receive or can get the source code, and must show them the license terms so they know their rights.